# Troubleshooting: error statuses when downloading an Artifact version

This entry covers errors specific to the Anthropic Compliance API request that streams one version of a Code Artifact, `GET /v1/compliance/apps/code/artifacts/{artifact_id}/versions/{version_id}`.

**The response is `404`.** There are four possible causes. The Artifact may not exist, or the API key may be unable to read it. The version may no longer be kept: publishing new versions drops older ones, so list the Artifact's versions again. Finally, the organization's customer-managed encryption key may be unusable, and in that case the request should be retried once the key can be used again.

**The response is `503`.** The content cannot be served at the moment. An upload that is still in progress can cause this, and so can an upload that was abandoned. Retry with backoff.

**The response is `422`.** Read `error.details.error_code`, because the two codes call for different handling.

With `multi_file_unavailable`, the API cannot return the version as a single file, for example because the version has more than one file. When the error's message says to, add the query parameter `multi_file_format=zip`, which asks for a ZIP archive of the files. That parameter does not help for a multi-file version of a Claude Doc or a Claude Sheet, which gets the same error either way.

With `file_set_unavailable`, three things are true together: the request already sets `multi_file_format=zip`, the version has more than one file, and one of those files has a path that the API cannot export. Do not retry this request.